**Q: I assumed Claude Approvals rules only match on file paths. Is that all they can look at?**

No, paths are one of three inputs. A rule in Claude Approvals (public beta, for organizations on Team and Enterprise plans) can decide from any of these:

- **Paths**: which files the pull request changes.
- **Facts**: details of the pull request itself, such as how many lines changed or who opened it.
- **Classifiers**: the answer to a question about the change, such as how risky it is or whether Code Review passed.

If your requirement depends on a directory, the size of the change or its author, paths and facts cover it. Reach for a classifier when neither of those can express what you want the rule to check.